A property-maintenance hotline routes tenant messages with Claude. Its eval records whether each message reached the right trade, yes or no, and a clarity mark out of ten. The developer wants the first shown as a share of cases and the second as an average with its spread.

In a hillclimb/v2 `state.json`, the `kind` of each `Metric` (a graded criterion) decides that presentation. `kind: "binary"` is displayed as % (n/N), and its `scale`, the upper bound of the raw score, defaults to 1. `kind: "float"` is displayed as mean±sd, with a default `scale` of 10.

```json
{
  "metrics": [
    { "id": "routed_ok", "kind": "binary" },
    { "id": "clarity", "kind": "float" }
  ]
}
```

Both ranges here match the defaults, so neither metric needs `scale` written out.